**Claude asks for a browser action that your code can't run**

Your application may support only some of the browser use tool's actions, or you may have turned some off. If a `tool_use` block names one of those, silently skipping it leaves a call unanswered, and the Claude API rejects the next request when that happens. Reply to the block anyway, with its `tool_use_id`, `"toolset_name": "browser"`, a text explanation, and `is_error: true`. That reply is an error result, and it applies to unimplemented and disabled members alike.